Keep the streamed text or drop it? An app on the Claude API settles that question only when the stream finishes. Even with the server-side fallback beta enabled, which lets the API pass a refused request to a different model, a request can end with no answer from any model. In that case the app discards everything it displayed or collected for the response. The signal for this outcome is the stop reason: its value is `refusal`.